Paying more in exchange for quicker output is an option on `claude-mythos-5-2`. The model, Claude Mythos 5.2, is rated moderate for latency relative to the current Claude lineup and is restricted to verified organizations. Where output speed matters enough to justify premium pricing, Messages API requests to this model can use the Claude Platform feature called fast mode.